Filling in for the plant manager, a shift lead knows the labor rate but has no idea of the burden rate. She also hasn't said who she is.

The `onboarding` skill of the Claude for Manufacturing plugin covers both points. Each confirmed commercial rate carries the date and the name of the person who gave it. Claude is told to ask who is giving the rates unless that was already said, and never to infer a name. The labor rate, once confirmed, is recorded with her name and the date.

A rate nobody knows becomes a marked placeholder with its assumption. It goes into the rates file beside the confirmed rates, labelled, and onto the gaps list, which reports what is still missing. When the real burden rate arrives, it becomes confirmed and drops off the gaps list.